**Q: I want a Claude Code subagent that fixes bugs as well as finding them. Which tools should it have?**

Anthropic's example `debugger` subagent is built for this, since it both analyzes and fixes issues. Its frontmatter reads:

```yaml
name: debugger
description: Debugging specialist for errors, test failures, and unexpected behavior. Use proactively when encountering any issues.
tools: Read, Edit, Bash, Grep, Glob
```

Edit is the notable entry. The example `code-reviewer` subagent lists only `Read, Grep, Glob, Bash`, while the debugger adds Edit because fixing bugs requires modifying code.

The debugger's instructions have it capture the error message and stack trace, identify reproduction steps, isolate the failure location, implement a minimal fix, and verify that the solution works.